**I assume the MCP Inspector drops its DPoP private key into `oauth.json` next to the other OAuth stuff. True? And does the proof show up in the Network log?**

Neither is the case. DPoP is the MCP Inspector's opt-in, per-server support for sender-constrained tokens, following MCP's experimental DPoP extension. The key it generates is stored with the tokens and cleared with them. Its private half goes to the secret store, which is the OS keychain when one is reachable, and never to `oauth.json`.

With this setting, the key is not persisted at all:

```
MCP_INSPECTOR_PERSIST_TOKENS=none
```

As for the Network log, the `DPoP` request header is redacted there in the same way as `Authorization`.